On a Monday morning, an office manager at an architecture firm notices that nobody can get an answer from Claude in Slack. Mentions in the project channels get no reaction and no reply, direct messages are just as quiet, and she is sure nobody touched any setting on the Claude side over the weekend.

With Claude Tag, which lets people reach Claude in Slack by mentioning `@Claude`, this pattern points to lost authorization. Slack is able to revoke the Claude app's authorization for a workspace on its own, without an admin doing anything and without any change in Claude. The telling signs are the breadth of the silence, covering every channel and DM in the workspace, and the absence of any recent change. The remedy is for a Slack workspace admin to reinstall the Claude app on top of the current install, without uninstalling it first, since uninstalling deletes the workspace's Claude data.